**A colleague told me Lazy AI's JavaScript came out syntactically correct 73% of the time with Claude. Did I remember the number properly?**

No, that mixes up two figures from Anthropic's case study on Lazy AI, a platform for building web apps from conversational prompts. The accuracy in generating syntactically correct JavaScript code rose to 64% after Lazy AI integrated Claude 3.5 Sonnet. The 73% figure is a separate metric: the success rate for first-attempt feature implementation. The case study says the 64% JavaScript accuracy provides a more reliable foundation for the web applications built on Lazy AI's platform.